**I'm scripting workspace management against the Claude API. Which methods and paths do I need to list, create, read, change and retire a workspace?**

The Claude API beta reference gives five workspace endpoints for this:

```
GET  /v1/organizations/workspaces
POST /v1/organizations/workspaces
GET  /v1/organizations/workspaces/{workspace_id}
POST /v1/organizations/workspaces/{workspace_id}
POST /v1/organizations/workspaces/{workspace_id}/archive
```

In order, these are List Workspaces, Create Workspace, Get Workspace, Update Workspace and Archive Workspace. The first two act on the collection path, and the other three take the workspace's ID in the path. Updates use `POST` on the single-workspace path, and archiving uses `POST` on the same path with `/archive` appended.